To watch an agent read and write memories during a self-hosted Claude Managed Agents session, look for regular tool events in the event stream, since that is how memory access appears. To inspect or change stored memories by hand, use the Claude Console just as you would for a cloud session. The same parity with cloud sessions holds for redaction and for memory versions. Memory store support on self-hosted sandboxes is currently beta.